# Questions from developers behind a Claude apps gateway

**"I got `upstream rate limit exceeded`. Where is the provider's real message?"**
It is in the gateway's operational log. Upstreams other than `provider: anthropic` may name account IDs, role ARNs and project IDs in their error text, so for statuses other than `400` and `413` the gateway shows generic wording per status, and this line is its `429` text. An Anthropic API upstream's error body is passed along untouched.

**"What is `capability_rejected: prompt_too_long`?"**
Gateway v2.1.233 or later substitutes this token for Amazon Bedrock's `Input is too long for requested model.` Claude Code responds by compacting automatically, the same reaction it has to `prompt is too long`.

**"Why didn't the gateway try the next upstream?"**
Failover happens on a timeout, `5xx`, `429`, `401`, `403` and, from gateway v2.1.198, `404`. Any other `4xx` is put down to the request itself and returned.

**"My error was a `429`, and it still didn't fail over."**
Check whether that upstream has `forward_user_identity: true`, the setting that tells a proxy you run which developer sent a request. A `429` from such an upstream to a request carrying your email is returned to you directly, so the proxy's per-user limit holds.

**"And a `403` from Amazon Bedrock?"**
From gateway v2.1.348, there is no failover when the request carried a user profile ID and the reason is something other than the gateway's AWS credentials or Bedrock IAM permissions. An administrator should check whether Anthropic has restricted or banned the user profile.